Positive, negative or neutral is how thesis impact gets rated in the summary that accompanies an earnings update; that summary also flags guidance changes and beats or misses on key metrics. Alongside it comes the full document, 8-12 pages in DOCX format. These two deliverables are Step 4, "Deliver Output", of the earnings command in the equity-research vertical plugin of Anthropic's GitHub repository anthropics/financial-services.